`delivery_health.traces`, in the Anthropic Terraform provider's `anthropic_beta_telemetry_destination` data source, holds the most recent results of delivering spans to an OpenTelemetry destination. It has three read-only String fields. `last_error` describes the most recent failed delivery and `last_error_at` gives its time; both are null until a delivery first fails. `last_success_at` is the time of the most recent successful delivery, or `null` if none has succeeded yet.

```hcl
output "trace_health" {
  value = data.anthropic_beta_telemetry_destination.example.delivery_health.traces
}
```